**Q: I keep hearing about "Managed Agents" from Anthropic. What is it, and what would I have to set up myself?**

Claude Managed Agents is a suite of APIs for building and deploying agents at scale. Your side of the work has three parts. First, you define agents, giving each one its specific tools, persona and capabilities. Second, you configure environments, which are sandboxes with the right packages and network controls for the job. Third, you start sessions, meaning individual runs of an agent, from your own application. Once a session begins, Claude carries out the task inside an isolated container, and the agent loop runs on Anthropic's infrastructure.